To tidy up a long query, a data engineer shortens its variable names and writes a few values straight into the call. Nothing complains, but no report shows up. The `tres-report-create` skill in the TRES Finance plugin for Claude Code explains why: export parameters must be passed as GraphQL variables named exactly `exportName`, `exportFormat` and so on. The BFF, the TRES backend that receives the query, reads them from `info.variable_values` by name, so inline literals or renamed variables such as `$ef` silently create no report.

The engineer should restore the names used in the skill's working form:

```graphql
query($limit: Int, $offset: Int, $timestamp_Gte: DateTime, $timestamp_Lte: DateTime,
      $exportFormat: String, $exportName: String, $currency: String, $outputFormat: ReportOutputFormat) {
  transaction(limit: $limit, offset: $offset, timestamp_Gte: $timestamp_Gte,
              timestamp_Lte: $timestamp_Lte, exportFormat: $exportFormat,
              exportName: $exportName, currency: $currency, outputFormat: $outputFormat) {
    results { id }
    totalCount
  }
}
```